**I gave Claude Fable 5.2 a subagent tool and ran a few quick tasks. It did everything itself. Is something broken?**

Probably not. Claude Fable 5.2 has no fixed rate of delegation, and how often it hands work to a subagent (another agent it starts through your tool) depends on your harness and your tasks.

Your result matches one of Anthropic's tests: on short tasks with a minimal subagent tool, the model rarely started a subagent. The same model delegated readily in an agentic coding product whose prompts invite delegation. A quick trial with a bare tool therefore may not predict production behavior if your system prompt, skills or agent files tell the model to delegate.